Plugin hooks and workflow scripts in Claude Code are subject to a nesting limit on the values they hand back. Version 2.1.299 changed them so that a returned value nesting deeper than 28,000 levels is refused, and the resulting error names the limit. For workflow scripts this is a reduction, since they previously allowed 100,000 levels.